**The tres-erp-rule-suggestions Skill**

The TRES Finance plugin for Claude Code, kept in the GitHub repository anthropics/claude-plugins-community, includes a skill named tres-erp-rule-suggestions. It guides users through creating ERP accounting rules for crypto organizations on the Tres Finance platform. An ERP rule in this setting decides which accounting entries a transaction maps to. The skill maps every transaction type to the correct entries in the chart of accounts, the organization's list of ledger accounts, by means of a layered rule engine.

Its front matter sets `user_invocable: true`, so a user can invoke it. The stated trigger is a user's request to create, review, or fix ERP rules or accounting mappings for an organization.

One channel carries all of the work. Data fetching, validation, and rule application all go through the tres-finance MCP server, and the skill therefore needs neither scripts nor database access.

Because everything depends on that server, Step 1 opens with a check of the connection. Claude is told to validate the MCP connection and identify the organization with this GraphQL query:

```graphql
query { viewer { orgName displayName organizationSettings { calculateCostBasisByInternalAccount costBasisStrategy } } }
```

The query returns the organization's name, its display name, and two cost basis settings. If the MCP is not connected, or if the organization doesn't match, the skill instructs Claude to ask the user to reconnect. The organization name comes from `get_viewer`, so the user supplies no CLI argument.